**Q: Fresh install of litigation-legal from claude-for-legal. Can I skip the interview and build my profile with `/litigation-legal:customize`?**

That won't work, because customize only adjusts a profile that already exists. The skill tells Claude to begin by reading the plugin config and the shared company profile one level up:

```
~/.claude/plugins/config/claude-for-legal/litigation-legal/CLAUDE.md
~/.claude/plugins/config/claude-for-legal/company-profile.md
```

If the plugin config does not exist, or if it still contains `[PLACEHOLDER]` values, the instructed reply is: "You haven't run setup yet. Run `/litigation-legal:cold-start-interview` first — customize is for adjusting a profile you already have." Complete the cold-start interview, then use customize for later changes.